Birdwatchers describe what they saw, and an app suggests the species. Two bug reports arrived after the upgrade to Claude Haiku 5.5: the answer card is sometimes empty, and the developer's debug panel for the model's thinking shows nothing.

Each symptom has its own fix.

**Empty answer card.** The code treats the first content block as the answer. Adaptive thinking is on by default in Claude Haiku 5.5, so a response can open with one or more `thinking` blocks even if the request never mentions thinking. The app must select blocks by their `type` field rather than by position. Jumping to the second block isn't reliable either, since several thinking blocks may lead.

**Empty debug panel.** Claude Haiku 5.5 omits thinking text by default. Setting `thinking.display` to `"summarized"` makes the response include summarized thinking for the panel.